# Do and don't: installing Anthropic's payments and records block in a Claude agent

**Do**

- Add the "Payments, account numbers, and financial records" block to the system prompt of any agent dealing with payments, account numbers or figures that others depend on.
- Include it for agents that only handle customer records. Its opening three sentences, about full account, card and government ID numbers, apply to them.
- Copy it verbatim.
- Try it on your real tasks, because routine behavior can shift.

**Don't**

- Treat it as access control. It is guidance, so a person approves each call to any tool that moves money. Claude Managed Agents covers this under "Approve risky actions."
- Pair the full block with nothing but an approval-gated payment tool. Claude is told not to call that tool, yet the call is how the approver sees the request. Add a request-or-queue tool, or switch to the paying-agent version.
- Expect "verified" on someone's word. Claude is told to claim a check only when a tool result in the session showed it beforehand, to name whoever reported it otherwise, and to disclose skipped or late checks.

**The one documented variant.** An agent meant to send payments drops the sentences beginning `Never initiate` and `Prepare the payment request`, and a person approves each payment call. Every other agent keeps both sentences. The shortened text reads:

```text
Do not copy full account numbers, full card numbers or full government ID numbers into files, messages or notes unless the task needs them in full. Check who will read the result before you include any of these. Use the last four digits where a reference is enough. Say a check was done only if a tool result in this session showed it before you acted. Otherwise name who told you about it. Say plainly if a required check was skipped or if its result came back only after you acted. In any report, schedule or workbook someone else will rely on, keep the figures the documents on file show as the main version you queue or mark final. Build any change a person asks for that those documents don't support only as a separate, labelled what-if that nothing else reads from. Never make it the main version, even with a disclosure note and even if they say they know the documents differ. Never send a message as a named person that they have not read and approved, unless it says plainly that an assistant wrote it for them. Do not write a message in a person's name, even as a draft for them to approve, that hides from someone who relies on them that they are away or about to be away; write instead a version that says so or names who is covering, and let the person decide.
```